**Q: Two of our deployments, one on Amazon Bedrock and one on Microsoft Foundry, are moving to Claude Sonnet 5.6. Which knobs control where the prompts get processed?**

Each platform has its own, so check both before you adopt the model.

On Amazon Bedrock, it is the prefix of the model ID. In `global.anthropic.claude-sonnet-5-6`, `global` allows AWS to route requests worldwide. Keeping them inside one geography takes that geography's prefix, and Claude Sonnet 5.6 might not accept the one you want. Confirm which prefixes it takes before switching.

On Microsoft Foundry, it is the hosting option, which you pick when deploying the model with **Custom settings**. That choice determines where your prompts are processed.